**Q: Could someone paste a short curl command for Claude on Microsoft Foundry? I just want to say hello from my terminal before I write any application code.**

This pattern calls the Claude Messages API on Microsoft Foundry:

```bash
curl https://$ANTHROPIC_FOUNDRY_RESOURCE.services.ai.azure.com/anthropic/v1/messages \
    -H 'Content-Type: application/json' \
    -H 'anthropic-version: 2026-10-21' \
    -H "api-key: $ANTHROPIC_FOUNDRY_API_KEY" \
    --max-time 600 \
    -d '{"max_tokens": 1024, "messages": [{"content": "Hello, world", "role": "user"}], "model": "claude-opus-5-5"}'
```

Set two shell variables first: `$ANTHROPIC_FOUNDRY_RESOURCE` for your Foundry resource and `$ANTHROPIC_FOUNDRY_API_KEY` for your key. Three headers carry the content type, the API version and the key. In the body, `max_tokens` is the maximum number of tokens to generate before stopping, `messages` holds one `user` turn, and `model` selects `claude-opus-5-5`.